"Tool use with Claude" is a module of the Claude Academy course "Claude with Google Cloud's Vertex AI". Following Introducing tool use and a Project overview, its lessons are Tool functions, Tool schemas, Handling message blocks, Sending tool results, Multi-turn conversations with tools, Implementing multiple turns, Using multiple tools, The batch tool, Tools for structured data, The text edit tool and The web search tool. The Quiz on tool use with Claude ends it.